Tissue clearing shows the difference between inventing a measurement and applying one. Developing tissue-clearing techniques, like developing super-resolution microscopy, creates a new measurement capability. Using tissue clearing to study liver fibrosis instead takes an existing tool into a novel application. Anthropic's Bio-Research plugin classes the first as the Technology dimension of Measurement and the second as its Logic dimension, in the Intuition Pumps reference of the scientific-problem-selection skill.